**Q: If I use the VS Code extension instead of the terminal, where do my claude.ai connectors come from, and which settings control them?**

The route is the same in both. A connector is an MCP server set up on your claude.ai account. In terminal, VS Code, JetBrains and Agent SDK sessions, Claude Code goes to claude.ai and fetches the connectors itself. Two things govern them in these sessions: Claude Code's own connector settings and the managed MCP configuration.

Other session types work differently. A cloud session receives connectors from the cloud host, and the Claude desktop app hands them to its local and SSH sessions in-process, so different controls apply there.